A solo founder wants an assistant that crunches numbers, talks to outside services, reuses documents from one session to the next and keeps track of a long conversation. He dreads building all that plumbing himself.

Anthropic addressed this in its May 22, 2025 announcement of four beta features on the Anthropic API. Anthropic said that, together with Claude Opus 4 and Sonnet 4, the features let developers build agents that do four things without building custom infrastructure. The code execution tool lets an agent execute code for advanced data analysis. The MCP connector links it to external systems through Model Context Protocol (MCP) servers. The Files API stores and accesses files across sessions. Extended prompt caching maintains context for up to 60 minutes. Each item on the founder's list maps to one of these features.